# How to configure Claude Code background sessions before they start

These steps rely on behavior that Claude Code 2.1.143 (May 15, 2026) reported, plus one addition from 2.1.144 (May 19, 2026). Run `claude --version` to see what you have installed.

**1. Pass configuration to the dashboard.** `claude agents` accepted `--add-dir`, `--settings`, `--mcp-config` and `--plugin-dir`, and applied them both to the dashboard and to background sessions dispatched from it.

**2. Set defaults for dispatched sessions.** The flags `--permission-mode`, `--model`, `--effort` and `--dangerously-skip-permissions` set defaults for sessions launched from the view.

```bash
claude agents --mcp-config <config> --model <model> --effort <level>
```

**3. Check your permission setting.** Sessions launched from `claude agents` honored `permissions.defaultMode` in settings.json. Before 2.1.143 that value was overridden to auto mode. A session started as `claude --bg --dangerously-skip-permissions` kept that flag across retire and wake.

**4. Send a running session to the background.** `/bg` carried over `--mcp-config`, `--settings`, `--add-dir`, `--plugin-dir` and `--strict-mcp-config`, so MCP servers and settings survived a respawn. Both `/bg` and detaching with `←` kept two more flags:

- `--fallback-model`, so an overloaded worker dropped to the fallback model and did not hard-fail.
- `--allow-dangerously-skip-permissions`, so bypass-permissions stayed available in the forked worker's Shift+Tab cycle.

From 2.1.144, both routes also kept directories that had been added mid-session with the `/add-dir` command.

**5. Decide on worktrees.** For a repository where worktrees are impractical, the setting `worktree.bgIsolation: "none"` lets background sessions edit the working copy directly, with no `EnterWorktree` step.